A `session.status_idled` webhook from Claude Managed Agents can mean the agent awaits input or that the session paused at its budget, and the body does not say which. The answer sits in `stop_reason` (`budget_reached` for a budget pause), found by listing the session's events; the session object lacks that field. Other details, including `outcome_evaluations`, are also left off the body and call for fetching the resource, and credential secrets never ride along. This intentional design is called the thin payload.